**Git commands for managing a manual worktree with Claude Code**

The commands `git worktree list` and `git worktree remove` handle the upkeep of worktrees, the separate working directories of one repository, that you created yourself for Claude Code. Starting a session in such a worktree needs no flag; change into the directory and launch Claude:

```bash
cd ../project-feature-a
claude
```

The list command shows your worktrees:

```bash
git worktree list
```

The remove command takes the path of the one you have finished with:

```bash
git worktree remove ../project-feature-a
```